Doppel is a social engineering defense platform that is powered by Claude, Anthropic's AI model, and listed on Claude Marketplace. Its listing calls it "the agentic platform for Social Engineering Defense." The listing names three things that Doppel protects: people, AI agents, and brands. It also names the threats the platform addresses, which are multi-channel phishing, impersonation, and fraud.